**What a video-posting Claude agent has to check**

Producing a video is only the first job for a Claude agent that publishes to social media. After generating the content with its tools, the agent might also have to confirm that quality and timing are right, that the audio lines up with the visuals, and that the post actually reached the social platforms. Each check requires Claude to look at what its earlier actions produced. Complex workflows like this one are where environment inspection, the observation of an action's results, is particularly valuable.